**Q: Does `/logout` erase my Claude Code session data?**

It doesn't. After you run `/logout` in Claude Code, the session data stored on your computer is still there, including transcripts in `~/.claude/projects/`.

To remove most of it, quit Claude Desktop completely, exit every Claude Code session in a terminal or editor, and run:

```bash
claude daemon stop --any
claude purge --all --yes
```

The first command stops background sessions. `claude purge` needs Claude Code v2.1.288 or later; on v2.1.126 through v2.1.287, the second command is `claude project purge --all --yes`. A purge leaves some data behind, such as `~/.claude/jobs/`, `~/.claude/paste-cache/`, and the Claude Desktop data folder. For complete removal, an administrator can wipe the computer with the organization's device management tool.